Someone who wants to talk face to face with a French speaker can ask Claude something like "Help me talk with someone who speaks French." Before making that request, Anthropic's instructions say to update the Claude app on the phone and start a chat. These steps are how a user begins live translation, the beta feature from December 17, 2026, in which Claude translates aloud for two people sharing one phone.